A user researcher keeps interview screenshots and a grid of findings on her Miro boards, and she asks whether Claude's connection to Miro deals with pictures and tables or only with sticky notes. The Miro connector's listing shows dedicated tools for both. Its image tools and table tools are:

```
image_get_data
image_get_upload_url
image_get_url
table_create
table_list_rows
table_sync_rows
```

The first three, `image_get_data`, `image_get_upload_url` and `image_get_url`, are the image tools. The last three, `table_create`, `table_list_rows` and `table_sync_rows`, are the table tools. They fit the listing's use cases, which include images and tables among the things Claude can lay out on a board when it builds one from scratch or brings research onto the canvas.